**Data silos in biopharma: the Bristol Myers Squibb case**

Siloed data is information held in systems that are disconnected from one another. Bristol Myers Squibb (BMS), one of the world's largest pharmaceutical companies, has amassed over decades one of the deepest scientific archives in its industry, spanning research, clinical, manufacturing and commercial data. Anthropic's case study "Speeding up new medicine discovery" says that BMS wanted to connect its people, systems and institutional knowledge in order to unlock data and expertise long trapped in disconnected systems. That ambition covered the entire value chain, from early drug discovery through manufacturing quality and commercial operations.

Greg Meyers, EVP and Chief Digital and Technology Officer of BMS, framed the problem this way: "Most enterprise AI stops at the chatbot. The real prize is the untapped value still trapped behind decades of data silos… Anthropic's Claude gives us the agentic capabilities, pace of innovation, and security necessary to connect our systems."

The company-wide goal follows from that view. BMS aimed to make decades of siloed data instantly accessible and actionable, regardless of where the data lives or which function owns it. For researchers, this meant that they could use Claude to query, work with and analyze company data directly, rather than depend on dashboards built by internal teams.

The connections were made through MCP integrations, which link Claude to the company's internal data sources. The case study reported dozens of sources connected in this way, with thousands more under consideration.